A junior developer is reading test output in Claude Code when text that she never typed shows up in the session: `/steward --tend`. Earlier she saw `Claude resuming /loop wakeup`. She wonders whether she hit a shortcut by accident and whether she should stop what she's doing.

Both lines are routine. That morning she ran `/ship`, which opened her pull request and started a watch, the name for Claude's ongoing work on it. A watch can also be started with `/steward` on a pull request that's already open. Claude Code itself enters `Claude resuming /loop wakeup` or `/steward --tend` when Claude checks the pull request during a watch.

No response is needed from her, and she can keep working in the session as she was.